# Design note: what the Claude Code retry watchdog will and won't wait out

Unattended Claude Code sessions, such as CI jobs, have nobody present to resend a failed message. The retry watchdog covers that gap. With it on, Claude Code keeps retrying `429` and `529` capacity errors past the limit in `CLAUDE_CODE_MAX_RETRIES`:

```bash
export CLAUDE_CODE_RETRY_WATCHDOG=1
```

An ordinary `529` suits this treatment. It means the API is temporarily at capacity across all users. It isn't the account's usage limit, and it doesn't count against quota. In a session that shows `API Error: Repeated 529 Overloaded errors`, Claude Code has already made several retries before printing the message.

A pipeline still needs a failure path, because the watchdog gives up on some responses. For requests outside fast mode, these include:

| Response | Details | Claude Code version |
| :- | :- | :- |
| Spend limit | A `429` for a usage-credit spend limit, or for a gateway spend cap that resets on a schedule | v2.1.239 or later |
| Exhausted usage credits | An out-of-credits `429` that has no `anthropic-ratelimit-unified-overage-status` or `anthropic-ratelimit-unified-representative-claim` header | v2.1.239 or later |
| Marked not retryable | A `429` or `529` carrying `x-should-retry: false` | v2.1.311 or later |

The last row has one exception. When the API couldn't check the user's usage credits, Claude Code retries the request despite the `x-should-retry: false` header.

The status code alone therefore doesn't predict the outcome. A `529` without that header keeps being retried, while one marked not retryable ends the retries on v2.1.311 or later. Fast mode requests aren't covered by these three rules.